Two friends installed Claude Code on the same afternoon, and neither could run `claude` afterward. Noor uses Nushell on Linux. Ben uses Zsh on his Mac, with `~/.zshrc` linked to a file in his dotfiles folder.

Both setups are ones where the Claude Code installer leaves PATH, the directories a shell searches for programs, unchanged. On macOS or Linux, that happens when the shell isn't Zsh, Bash or fish, which covers Noor. It also happens when the shell's startup file, such as `~/.zshrc`, is a symlink, which covers Ben.

Each adds the install directory `~/.local/bin` by hand. Noor uses her shell's own configuration syntax and restarts the terminal. Ben needs this line in his Zsh configuration:

```bash
export PATH="$HOME/.local/bin:$PATH"
```

Running `claude --version` in a new terminal confirms the fix.